# Decision guide: who refused your model in Claude Code?

A model choice in Claude Code can be refused by your cloud provider or LLM gateway, or by `availableModels`, the allowlist your administrators set in managed or policy settings. What you see points to the cause.

| What happens | Cause |
| - | - |
| A `Switched back to` message ending in an API error | The provider or gateway refused Claude Code's test request |
| `/model` rejects the switch with an error | The allowlist blocks the model |
| A startup warning names a requested and a substituted model, and the session starts on the default model | The allowlist blocks your `--model` flag, `ANTHROPIC_MODEL`, or `model` setting |
| `ANTHROPIC_DEFAULT_MODEL` has no effect | One possible cause is that the allowlist blocks its model, so the variable is ignored |
| `/fast` says "is not in your organization's allowed models" | Fast mode would put the session on an unlisted model |
| Claude Code exits with an error at launch when given `--advisor` | The allowlist blocks the advisor model |
| The advisor is disabled for the session | The allowlist blocks the `advisorModel` setting |

A background session handles a blocked `--advisor` flag differently: it starts without the advisor instead of exiting.

When the provider is the cause, the message looks like this:

```text
Switched back to Opus 4.8 because Opus 5.5 is not available to you on Amazon Bedrock
API error: 403 ...
```

Fix the error on the last line first. Then choose the model again, or run `/model` with the ID your provider uses for it.